**Q: When is it okay to let MCP results grow past 100 KiB? We just took self-hosted Claude Managed Agents from 0.16.0 to 0.20.0.**

Once two things are true: you're sure that you'll keep 0.20.0, and your servers have enough memory for results of up to 8 MiB. Until then, keep `mcp.max_result_bytes` at `102400`, which preserves the old 100 KiB limit on a stored result from an MCP server.

The reason is rollback safety. If a session stores a larger result and you later roll back, that result can end the session permanently. The advice applies to upgrades from 0.16.0 or earlier where agents use MCP servers. When both conditions hold, remove the setting.